**Malformed input, exceeded limits and unprefixed IDs**

Copying an ID from a classic project's URL into a Claude Admin API project tags request (beta) fails, because that ID doesn't have a prefix that the endpoint expects. A badly formed body or query parameter fails in the same way, as does going over the limit on tag keys per request or tags per project. All of these produce a `400` error without an `error_code`.